A developer who has a JavaScript-based UI5 project and wants it in TypeScript can find a plugin for that conversion in the Claude plugin marketplace. It is built for coding agents such as Claude and is aimed at SAPUI5 / OpenUI5 work. According to its listing, it "Converts JavaScript-based UI5 projects to TypeScript." The plugin is called UI5 TypeScript Conversion, and its page is claude.com/marketplace/plugins/ui5-typescript-conversion.